A contract reviewer that handles one or two contracts itself and reads larger sets in parallel needs dynamic workflows from Claude Managed Agents (beta), plus a system prompt saying when a workflow run should start. In TypeScript, `await client.beta.agents.create({...})` defines it, and Python's `client.beta.agents.create` uses identical fields.

```typescript
const agent = await client.beta.agents.create({
  name: "Contract Reviewer",
  model: "claude-opus-5-6",
  system: "You review contracts. When you're asked to review more than a few contracts, start a workflow run that reads them in parallel and combines the findings. Review one or two contracts yourself, without a run.",
  tools: [{
    type: "agent_toolset_20260401",
    default_config: { permission_policy: { type: "auto" } },
    configs: [{ name: "web_fetch", enabled: false }, { name: "web_search", enabled: false }],
  }],
  multiagent: { type: "multiagent_20261001", workflows: { type: "enabled" } },
});
```